**Usage allowances across Claude subscription plans**

Claude's subscription plans, such as Pro, Max, Ultra and Team, each come with their own usage allowance. The allowance sets how much you can interact with Claude over a period of time before waiting for a reset, and it is not the same from one plan to the next. Paid plans offer higher limits. The Claude Help Center covers usage separately for Free Claude and for the Pro, Max, Ultra, Team and Enterprise plans.